A business school lecturer preparing a case on AI investment scans a starter list of companies and finds three familiar labs missing. The omissions are deliberate. The sector seed reference (`sector-seeds.md`) in the S&P Global plugin's funding-digest skill, part of the anthropics/financial-services repository, marks three AI companies as excluded from its seeds, the starter companies for a sector search.

According to the reference, Inflection AI's core team was absorbed by Microsoft in March 2024, and Adept AI was largely absorbed by Amazon in 2024. Historical funding rounds exist for both companies, but there is no new activity. DeepMind is left out on different grounds: it is a subsidiary of Alphabet and has no independent funding rounds. None of the three is to be used as an AI / Machine Learning seed.